**Running `ssh` in a terminal to test a Claude Desktop connection**

Running `ssh` in a terminal on your own computer shows whether an SSH connection that fails in Claude Desktop also fails outside the app. If the error's **View details** contains an `ssh` command, run that command. Otherwise, build one from the connection's settings. On Windows, the terminal must be PowerShell, because Desktop doesn't use the `ssh` that comes with Git Bash or WSL.